An astronomy group has a few thousand paper abstracts that a Claude research assistant searches by meaning. Disk space is plentiful, and a missed paper is the failure they care about. The developer wonders whether to choose a number format for the embeddings (numerical representations of text), which come from Voyage AI by MongoDB because Anthropic has no embedding model.

The relevant Voyage AI parameter is `output_dtype`, which takes five values:

- `float`: 32-bit (4-byte) single-precision numbers
- `int8` and `uint8`: 1-byte integers
- `binary` and `ubinary`: single-bit values packed into 8-bit integers

This team can leave it unset. `float` is the default and delivers the highest precision and retrieval accuracy. The four other options are quantized, lower-precision formats that save storage, memory and cost, and support for them varies by model.